What a company says it requires of AI vendors and what its contracts actually contain can differ, and Anthropic's ai-governance-legal plugin looks for that difference during onboarding. Claude goes vendor by vendor through the shared agreements, recording terms on data use, positions on liability, commitments on auditability and provisions specific to AI, and flagging where these leave gaps against the company's stated requirements. The step is set out in the plugin's cold-start-interview skill, published in the claude-for-legal repository.